**One request, many pieces**

Hannah maintains a storytelling app for a children's library. To show progress sooner, she planned to ask Claude for one sentence at a time, sending a new request for each and stitching the results together.

Response streaming in the Claude API makes that workaround unnecessary. With streaming enabled, Claude immediately sends an initial response indicating that it has received the request and is starting to generate text. A series of events follows, and each event contains a small piece of the overall response. An answer about quantum computing, for example, might arrive as "Quantum", then "computing", then "is".

All of these events belong to a single request to Claude, so Hannah sends her prompt once. In the Claude Python SDK, she adds `stream=True` to `client.messages.create` and loops over the returned object to receive each event.